**Four mistaken beliefs about failure handling in the Anthropic Go SDK**

**"The HTTP status alone decides whether a request is retried."** For most methods, such as `client.Messages.New()`, a Claude API response can include an `x-should-retry` header set to `true` or `false`, and the SDK obeys it in place of the status. A 5xx response is normally retried, but one marked `x-should-retry: false` is not. Some create methods, such as `client.Beta.Agents.New()`, are an exception: they retry only on 429 Too Many Requests or when the SDK couldn't connect, and `x-should-retry: true` doesn't widen that.

**"Retries fire back to back."** The SDK pauses between attempts. A `retry-after` header sets the length of the wait, and a short exponential backoff applies otherwise.

**"The retry count is fixed for the life of the client."** The default is 2, and `option.WithMaxRetries()` works at two levels. Here `ctx` is a context and `params` is an `anthropic.MessageNewParams` value:

```go
// Every request from this client: retries disabled
client := anthropic.NewClient(option.WithMaxRetries(0))

// This request only: up to five retries
message, err := client.Messages.New(ctx, params, option.WithMaxRetries(5))
```

**"Every error is an `*anthropic.Error`."** That type covers non-success status codes from the API. Errors with another origin have other types. When the SDK can't connect, `errors.As` finds a `*url.Error`, possibly wrapping a `*net.OpError`:

```go
var urlerr *url.Error
if errors.As(err, &urlerr) {
	println(urlerr.Error())
}
```